**Why a simple prompt may get no thinking**

An easy question sent to the Claude API can come back with no thinking at all, while the same model set differently reasons readily and at length. One setting behind this difference, on models that support it, is the effort level in `output_config.effort`. Low levels let Claude bypass thinking for simpler problems, and high levels lead to more willing, longer reasoning. Requests that run without thinking can still use the effort parameter, since it works in both situations.